For accounts, portfolio and orders held with Public, a Claude user has tools named `get_accounts`, `get_portfolio` and `get_history`, together with the pair `get_order` and `get_orders`. These five are supplied by Public Holdings, a connector in the Claude marketplace whose listing says that users can check their holdings from inside Claude.